To help a student study law in the format that fits how they learn, a plain-text file holds their study style, subjects and exam schedule. It is read on every use, and nothing in it is permanent, since any entry can be changed afterward. Alongside that, a study plan, outlines for each subject, flashcard buckets, a practice-exam log and a profile of classes, exam dates, weak areas and learning style are kept up. This is how the law-student plugin from anthropics/claude-for-legal works, with the file written during its cold-start-interview setup.